The instruction that proved most important across a whole Claude Code project, by its author's account, was written on day four and never changed afterward. It cast human and AI as "collaborators working together on technical problems," asked for communication that was "direct, professional, and collegial," and said it was "encouraged to push back with evidence when you disagree." Twilio's Michael Carpenter, who advises setting collaboration guidelines early, put those words in the CLAUDE.md instruction file of his Feature Factory project.